`default_config` and `configs` on an `mcp_toolset` control which tools of an MCP (Model Context Protocol) server a Claude Managed Agents agent may use. Setting `enabled` to false in `default_config` turns the server's tools off by default, and each `configs` entry with `enabled` set to true switches one named tool on. Together they form an allowlist (`TOOL_NAME` is a placeholder):

```json
{
  "type": "mcp_toolset",
  "mcp_server_name": "linear",
  "default_config": { "enabled": false },
  "configs": [{ "name": "TOOL_NAME", "enabled": true }]
}
```